A team lead finds messaging calls scattered across her group's Linux Zoom bot and wants them gathered into one tidy C++ class that new hires can learn quickly.

The Zoom plugin in Anthropic's knowledge-work-plugins repository offers a model: a `CommandHandler` class that wraps the Zoom Video SDK command channel, which exchanges custom data between participants in a session. `SendToAll` and `SendToUser` send commands and must be called from the GLib main thread. `SendToAllFromBackground` is thread-safe. `IsConnected` reports status. The SDK delegate, the object that receives SDK callbacks, forwards events to `OnCommandReceived` and `OnConnectResult`. `SetMessageHandler` registers the application's callback.

```cpp
bool SendToAll(const std::string& command);
bool SendToUser(IZoomVideoSDKUser* user, const std::string& command);
void SendToAllFromBackground(const std::string& command);
bool IsConnected() const { return m_connected; }
void OnCommandReceived(IZoomVideoSDKUser* sender, const char* command);
void OnConnectResult(bool success);
using MessageCallback = std::function<void(IZoomVideoSDKUser*, const std::string&)>;
void SetMessageHandler(MessageCallback callback) { m_callback = callback; }
```